A theatre box-office bot occasionally behaves as though a patron asked about matinee seats twice. The cause is ordering: the question was written to the transcript before the request, the request failed, and the patron's retry added it again. This matters with message threads (beta `message-threads-2026-08-12`, Claude Messages API), because a replay sends the app's transcript in full to start a new thread whenever the old one can't be continued.

Hand-written Python records the turn last, after `claude-opus-5-6` has returned a reply that isn't a refusal:

```python
history.extend(new_messages)
history.append({"role": "assistant", "content": reply.content})
previous_id = reply.id
```

The first line saves what was sent, the second saves the reply's `content` as an assistant message, and the third stores the id that the next continue request references. An exception raised earlier skips all three lines, so a failed turn never reaches later replays.